**Briefing: Automated Incident Response for AI Agents**

*Basis: Anthropic's Zero Trust for AI agents guide*

**Why speed matters.** The guide argues that manual response introduces delays during which a compromised agent keeps operating. Automated response limits exposure by acting at once, from terminating sessions to revoking credentials at machine speed.

**Division of labor.** Anthropic states the rule as "automate the bookkeeping around incidents, not the decisions." Note-taking, artifact capture, parallel investigation tracks and the postmortem draft should go to models. Containment calls, disclosure calls and customer-comms calls should stay with humans.

**Capability by tier.**

- *Foundation:* Anomaly alerts go to security operations with triage context drafted by a model. Before a person sees an alert, a triage agent produces a structured disposition (query, think, report). Response procedures are established for common alert types.
- *Enterprise:* High-confidence threats receive automatic containment. Suspicious agent sessions are terminated and credentials are revoked pending investigation.
- *Advanced:* Orchestrated response playbooks use graduated escalation. SOAR (security orchestration, automation and response) capabilities handle automated investigation and response, responses scale with threat severity, and containment is coordinated across multiple systems.

**Scope.** Monitoring and response catch threats after they emerge. The guide assigns the job of stopping threats before they start to prevention: input validation rejects malicious instructions at the boundary before an agent processes them, and output controls constrain what an agent can produce, limiting data leakage and harmful actions even when attackers succeed in compromising the agent's behavior.